**Q: Zoom in Claude computer use is opt-in, isn't it? I never set `enable_zoom`, so I figure I can skip it when upgrading.**

That was true of the earlier tool, where `enable_zoom` defaults to `false`. On `computer_toolset_20260801` the default is reversed: the `zoom` member is enabled unless you turn it off. The toolset also rejects the `enable_zoom` field.

You have two options. If your environment has no zoom implementation, disable the member through `configs` to preserve the old behavior:

```json
{
  "type": "computer_toolset_20260801",
  "configs": {
    "zoom": { "enabled": false }
  }
}
```

Otherwise, implement zoom and omit `configs` entirely. Claude can then inspect a screen region at full resolution, which helps with very small click targets.